Working in a cramped terminal pane, Olu runs `claude ultrareview` in a client's project he hasn't opened with Claude Code before. It exits with code 1 and a message starting `Error: Workspace not trusted. This terminal ...`.

The wording points at the terminal. Either it reported no row and column count, or it can't fit the trust question and its warnings. Since the question couldn't be shown, no review started.

Olu has two routes. He can enlarge the terminal, or use one that reports its size, and run `claude ultrareview` again. Alternatively, because the project is outside his home directory, he can run `claude` in that folder once and accept the workspace trust dialog, so later runs there don't ask. That second route doesn't work in the home directory, where trust is never saved.